A clinic-notes product summarizes patient visits with Claude. Its maker is splitting clinic customers into two workspaces, one with zero data retention (ZDR) for eligible clinics and one with 30-day retention for the rest. A developer is about to route an ineligible clinic's visit notes to the second workspace.

The company's Business Associate Agreement (BAA) with Anthropic has to be read first. If the BAA covers protected health information (PHI) only when ZDR is in use, PHI must stay out of any workspace that has 30-day retention turned on.

A different path exists for a company that wants to use PHI with a model that requires 30-day retention. It asks its Anthropic account team about a separate HIPAA-ready organization. Making the request doesn't clear the way: the developer sends no PHI until the account team confirms that the organization is ready.